**One Secret, two keys, one edit**

Your encryption key shares a Kubernetes Secret with the server API key of self-hosted Claude Managed Agents, so replacing the sample key means changing a single value. Beforehand, with clients and workers stopped, allow 6 minutes by default (31 on 0.15.0 or earlier), which is `sandbox.idleTimeout` plus 1 minute. Afterward, capture logs and take the server's Deployment down to zero, bringing it back when no pods remain. The value is `CMA_SERVER__API_KEY` in `cma-server-keys`, a Secret called `cma-onprem-server` if your objects have the earlier names.